# The shape of a List Federation Rules response

In the Claude API, `GET /v1/organizations/federation_rules` (called with an `org:admin` OAuth access token, never an Admin API key) responds with an object that has two members. The first, `data`, is an array of FederationRule objects. The second, `next_page`, is either a string or null.

A sample rule from a 200 response shows how each element of `data` is laid out. Its `type` is `"federation_rule"`, and its `id` starts with `fdrl_`, as in `fdrl_01SDCCSbTxrXDpWc1phhtcfK`. Beside these sit `name` (the sample uses `prod-deploy-pipeline`), `description`, `issuer_id`, `issuer_name`, `oauth_scope`, `token_lifetime_seconds` and `attributes`.

Two of the fields, `match` and `target`, are nested objects. In the sample, most of their values are placeholders:

```json
"match": {
  "audience": "audience",
  "claims": { "foo": "string" },
  "condition": "condition",
  "subject_prefix": "subject_prefix"
},
"target": {
  "service_account_id": "svac_01SDCCSbTxrXDpWc1phhtcfK",
  "type": "service_account",
  "service_account_name": "service_account_name"
}
```

Four keys make up `match`: `audience`, `claims`, `condition` and `subject_prefix`, with `claims` being a map whose values are strings. The `target` object has the type `"service_account"` and identifies the account both by a `service_account_id` with the prefix `svac_` and by a `service_account_name`.

The remaining fields of the sample rule fall into two groups. Workspace information is carried by `applies_to_all_workspaces`, `workspace_id` and the array `workspace_ids`. Audit information comes in three pairs of a timestamp and an actor ID: `created_at` with `created_by_actor_id`, `updated_at` with `updated_by_actor_id`, and `archived_at` with `archived_by_actor_id`.